**Questions and Answers for Those Who Missed Code w/ Claude SF 2026**

These answers draw on Anthropic's May 12, 2026 recap of Code w/ Claude, its annual developer conference, held in San Francisco.

*Can the talks still be watched?*
Anthropic posted the keynote and breakout session recordings on YouTube.

*What do the recorded talks show?*
Anthropic teams take viewers behind the scenes of building Claude. The talks also cover how customers such as Asana, Cursor, GitHub, Replit, and Vercel are designing agents that are ready for production.

*Which topics did the sessions cover?*
The range extended from prompting and model selection through architecting skills to scaling AI-native engineering teams. The material came as hands-on tutorials, customer deep-dives, and live coding sessions.

*Was there a common thread?*
Anthropic said there was. Its recap, titled "Building on the AI exponential," held that all the sessions came back to the same shift: the gap between an idea and production software is getting smaller, and the teams with the most leverage are designing for the AI exponential rather than reacting to it.

*Were more events planned after San Francisco?*
Anthropic announced two further stops. It said Code w/ Claude would go to London on May 20-21 and to Tokyo on June 5-6, and that all Day 1 keynotes and breakout sessions would be streamed live.